Purchasing managers at a furniture factory send an agent to compare supplier quotes for timber. They open the thread later and must scroll past a running commentary to learn which supplier came out ahead, because Claude Opus 5 tends to announce its next steps during agentic work.

To tune narration down, describe the cadence and shape of the messages in the prompt. This pattern for Claude Opus 5 covers the start, the middle and the end of a task:

```text
Before your first tool call, say in one sentence what you're about to do. While working, give a brief update only when you find something important or change direction. When you finish, lead with the outcome: your first sentence should answer "what happened" or "what did you find," with supporting detail after it for readers who want it.
```

It asks for the result first, with the quote-by-quote detail below.